`anthropic::types::messages` is the Anthropic Rust SDK module from which the Claude API quickstart imports `MessageCreateParams`, `MessageParam` and `Model`. `Client` is imported from the crate root, `anthropic`. The program's `main` is an `async fn` annotated with `#[tokio::main]` and returning `anthropic::Result<()>`, and its first statement creates the client with `Client::from_env()?`.

```rust
use anthropic::{
    Client,
    types::messages::{MessageCreateParams, MessageParam, Model},
};

#[tokio::main]
async fn main() -> anthropic::Result<()> {
    let client = Client::from_env()?;
    // build and send the request here
    Ok(())
}
```